**A file appeared in `review-cases/` in our EFS bucket. What do we do, and how fast?**

That file is a Safety Case. Under Enterprise Frontier Safeguards (EFS, beta) on Claude Models on Google Cloud (Google managed), one appears in `gs://YOUR_BUCKET/review-cases/` when automated review finds possible misuse. Your platform has 7 calendar days to respond, or Anthropic may take action.

Responding takes two steps. Investigate the Safety Case, then save a response file in the same bucket at this path:

```
gs://YOUR_BUCKET/review-responses/CASE_ID.json
```

Replace `CASE_ID` with the Safety Case's `id`. To avoid missing future cases, set up Pub/Sub notifications on each bucket for the `review-cases/` prefix and create a subscription for your ticketing or on-call tool.